**Reading a Claude bill line by line before proposing a model change**

An analyst has one month of usage from a service on Claude Fable 5.1 and wants to reprice it for Claude Fable 5.2. All rates are per million tokens (MTok).

*Line 1, batch jobs: 50M input, 10M output.* At Claude Fable 5.1's $5/$25 this is $250 + $250 = $500. At Claude Fable 5.2's $4/$20 it is $200 + $200 = $400.

*Line 2, interactive traffic: 20M uncached input, 4M output.* The $10/$50 rate gives $400, and the $8/$40 rate gives $320.

*Line 3, cache reads: 200M.* Claude Fable 5.1 charges $0.25, or $50; Claude Fable 5.2 charges $0.20, or $40. Each rate is 0.025x that model's input price. The same reads on Claude Fable 5 or Claude Mythos 5 cost $1/MTok, or $200, although those still-selectable models otherwise match Claude Fable 5.1 in tier, limits and per-token pricing.

*Line 4, cache writes.* On Claude Fable 5.2, budget $10 for 5-minute writes and $16 for 1-hour writes.

The input counts carry over, since Claude Fable 5.1 and 5.2 both use Claude Fable 5's tokenizer. They also share a 512-token cache minimum, a 1M context and 128K max output. Thinking is always on with default effort `high`, so switching it off is not a savings option on either, and neither takes prefill, sampling parameters or forced `tool_choice` (`any` or `tool` returns a 400).

One row is still missing from the proposal: Claude Opus 5.6. It is the starting point for most workloads, and Claude Fable 5.2, the most capable model open to all customers, is justified when evals at higher effort still fall short.